# How to Sign In to Claude Code with Amazon Bedrock Using the Wizard

If you have AWS credentials, the Claude Code login wizard connects you to Amazon Bedrock. The wizard takes care of the Claude Code side. The AWS-side prerequisites are yours to complete, once per account.

**Step 1: Enable Anthropic models.** Use case details must be submitted before an AWS account invokes an Anthropic model for the first time. Confirm that you have the right IAM permissions, go to the Amazon Bedrock console, open the **Model catalog**, select an Anthropic model, and submit the use case form. Access is granted immediately after you submit.

**Step 2: Start Claude Code.**

```bash
claude
```

When the login prompt appears, select **3rd-party platform** and then **Amazon Bedrock**.

**Step 3: Pick an authentication method.** The wizard lists four:

1. An AWS profile detected from your `~/.aws` directory
2. An Amazon Bedrock API key
3. An access key and secret
4. Credentials already in your environment

**Step 4: Set the region and models.** Enter your region when asked. The wizard verifies which Claude models your account can invoke and lets you pin them.

**Step 5: Let the wizard save.** The result goes into the `env` block of your user settings file, so there are no environment variables to export by hand. That file is `~/.claude/settings.json`, or `$CLAUDE_CONFIG_DIR/settings.json` when `CLAUDE_CONFIG_DIR` is set.

To change credentials, region, or model pins later, run `/setup-bedrock` at any time. Its model pin step begins from the models you currently have pinned.